A tech lead at a logistics company has three tool servers to connect to Claude Code. One is an experiment for a single repository, one is a personal notes search he wants everywhere, and one queries shipments for the whole team. He needs to know where each setup is stored and who gets it.

These are MCP servers, programs that give Claude tools, and the `--scope` option of `claude mcp add` settles both questions:

| Scope | Who can use it | Saved in |
|---|---|---|
| `local` (default) | You, in one project | `~/.claude.json`, under that project's path |
| `user` | You, in all your projects | `~/.claude.json` |
| `project` | Everyone who clones the project | `.mcp.json` in the project's root folder |

The experiment can stay at the default `local` scope. The notes search gets `--scope user`, and the shipment server gets `--scope project` so that every clone of the repository has it.